The same person might manage settings and members in one Claude Platform workspace and use nothing but the playground in another. The first case is Workspace Admin and the second is Workspace User. Creating and managing API keys and using the API belong to Workspace Developer, or to Workspace Limited Developer, which has some Claude Console limits. Viewing workspace billing information belongs to Workspace Billing. These are workspace roles, held per workspace.